**A card that stays wrong signals an upstream problem**

Getting the same card wrong again and again points to trouble that arose before the drill, since flashcards rehearse material already studied and do not teach a rule. The recommended fix is to go back and re-read the underlying material or to work through the concept with `/law-student:socratic-drill`. This limit is stated by `/law-student:flashcards`, the flashcards skill in the law-student plugin of Anthropic's claude-for-legal repository.